**The key's organization in the Claude Tag API**

The Enterprise Admin API key sent with a Claude Tag API request determines the organization that the request affects. For this to work, the key must belong to the Claude Enterprise organization as a whole. Requests never name an organization themselves, so every call acts on the one that owns the key. The Claude Tag API is a beta feature restricted to Claude Enterprise organizations.